Typography, animations, background effects and themes are the areas where Anthropic found targeted prompting works well for Claude's frontend output, because each translates cleanly to code Claude can write. They follow from a general rule: Claude executes better the more an aesthetic improvement maps to implementable frontend code. Anthropic stated that rule, thinking about design as a frontend engineer would, as the core insight of its November 12, 2025 article "Improving frontend design through Skills".